**Tracing values: how strings in a GitHub token line up with Anthropic's configuration**

Workload Identity Federation (WIF) lets a GitHub Actions job exchange a GitHub-signed token for a short-lived Anthropic access token for the Claude API. Several strings appear in both the token and the Anthropic configuration, and following them explains the setup.

The token comes from a step like this one, in a job that has the `id-token: write` permission:

```yaml
- name: Fetch GitHub OIDC token
  run: |
    curl -sS -H "Authorization: Bearer $ACTIONS_ID_TOKEN_REQUEST_TOKEN" \
      "$ACTIONS_ID_TOKEN_REQUEST_URL&audience=https://api.anthropic.com" \
      | jq -r .value > /tmp/gha-jwt
```

The runner supplies both variables. `ACTIONS_ID_TOKEN_REQUEST_URL` is the address to call, and `ACTIONS_ID_TOKEN_REQUEST_TOKEN` is the bearer credential for that call. The JWT itself arrives in the `value` field of the response, which `jq -r .value` pulls out into `/tmp/gha-jwt`.

On Anthropic's side, a federation rule names the runs to trust in its `match` object:

```json
"match": {
  "subject_prefix": "repo:your-org/your-repo:ref:refs/heads/main",
  "audience": "https://api.anthropic.com",
  "claims": { "repository_owner": "your-org" }
}
```

| Value | In the token | In Anthropic's configuration |
|---|---|---|
| `https://token.actions.githubusercontent.com` | `iss` | `issuer_url` of the federation issuer |
| `https://api.anthropic.com` | `aud` | `match.audience` |
| `repo:your-org/your-repo:ref:refs/heads/main` | `sub` | `match.subject_prefix` |
| `your-org` | `repository_owner` | `match.claims` |

The first value is GitHub's hosted issuer, from which every workflow run can request a signed token. The second is the one that the workflow selects, through the `audience` query parameter at request time; in JavaScript, `core.getIDToken('https://api.anthropic.com')` sets it. The last two describe the run. Write the `match` object so that it accepts only the workflow runs you intend to trust.